**What are the default ceilings for a dynamic workflow run, in agent count and in time? Self-hosted Claude Managed Agents, stock settings.**

One run can start 1,000 agents by default, and a run can last about a day. A run here is the background execution of a script that an agent wrote to start many agents and combine their results. The feature, dynamic workflows, is in beta.

If you want smaller runs, lower `workflows.max_agents_per_run` in the server's settings file and apply the change. That setting is the number of agents that each new run can start. For cost control, also have your clients set a session budget on every session whose agent has workflows.